The profile-loading step of `fto-triage`, the freedom-to-operate skill in the ip-legal plugin of Anthropic's claude-for-legal repository, checks whether the practice profile has been filled in. If `~/.claude/plugins/config/claude-for-legal/ip-legal/CLAUDE.md` still contains `[PLACEHOLDER]` or `[Your Company Name]`, the skill tells Claude to say the profile is not configured and to offer two choices. One is running `/ip-legal:cold-start-interview`, which the skill describes as taking 2 minutes. The other is saying "provisional," which runs the triage against generic defaults.